A new contributor has cloned anthropics/anthropic-sdk-python, the Anthropic Python SDK, and learned that most of it is generated from the OpenAPI spec. She wants a map of the part that people write by hand, so she knows where to start reading.

The repository's CLAUDE.md points to `src/anthropic/lib/`, which holds the hand-written code and which the generator never touches. It lists seven helper packages:

- `streaming/`
- `tools/`
- `credentials/`
- `environments/`
- `middleware/`
- `sessions/`
- `_parse/`

Beside them are four shared modules: `_files.py`, `_retry.py`, `_scoped_client.py` and `_stainless_helpers.py`.

She should keep in mind that `lib/` isn't the only place with human-written lines. The guide says custom methods, imports and whole blocks also sit inside many generated files, including `_client.py` and `_base_client.py`.